The design review at a moving-and-storage company ends with one question for the developer who proposed blocking hand edits to Claude's Slack settings: what does the block leave uncovered?

The proposal relies on Claude Tag read-only mode, which makes claude.ai and Slack refuse most manual changes. It has two limits to plan for.

First, people can still widen Claude's access. The mode allows some changes to Claude Tag Bundles, which give Claude access to things such as repositories. Comparing each Bundle's repositories, plugins, credentials, and domains with what the team's scripts set catches some of them.

Second, some refused changes, such as disconnecting a Slack workspace, have no Claude Tag API endpoint. An organization owner must turn the mode off in claude.ai, and it refuses nothing until an owner turns it back on.

The Claude Tag API is in beta, for Claude Enterprise organizations only.